**OAuth succeeds, yet my Zoom Phone API calls return 403. I suspect scopes. Is that a reasonable guess?**

It is. The fast decision tree in the Zoom Phone preflight runbook, a checklist in the partner-built Zoom plugin in Anthropic's knowledge-work-plugins repository, covers the case where OAuth works but the API fails with 401 or 403. It names two likely causes: a scope mismatch or stale authorization. Your guess matches the first. To rule out both, use two checks from the runbook's app and OAuth step. Confirm that the required Phone scopes are added to the app, and confirm that the app was installed or re-authorized after any scope change.